**More parallel agents per workflow run in Claude Code?**

*My Workflow tool runs fan out to lots of agents that mostly wait on the model. The concurrency cap looks like the bottleneck. Can I lift it?*

Set `CLAUDE_CODE_WORKFLOW_MAX_CONCURRENT_AGENTS`. Claude Code 2.1.269, released September 11, 2026, added this environment variable to raise the Workflow tool's limit on concurrent agents. The limit applies per run, and the variable accepts values from 1 to 256. It was added for inference-bound fan-outs, meaning runs like yours where many agents are launched and their time goes to model inference. For example:

```
export CLAUDE_CODE_WORKFLOW_MAX_CONCURRENT_AGENTS=64
```

The value 64 is only an illustration, and 256 is the highest the range allows.